**The client-intake skill and the intake bottleneck in law school clinics**

Anthropic's GitHub repository anthropics/claude-for-legal contains a plugin called legal-clinic, built for law school clinics, where law students supervised by clinical professors provide free legal services. One of its skills, client-intake, handles the first conversation with a new client and the write-up that follows. A student invokes it with this command, optionally adding a practice area hint as an argument:

```
/legal-clinic:client-intake
```

The skill is meant for three occasions: starting a new client intake, running an intake interview, or writing up a new client's situation. It combines practice-area templates, cross-area issue spotting (noticing legal problems outside the area being discussed), conflict flags and triage classification.

The skill gives a reason for existing. It describes intake as one of the biggest bottlenecks in clinics. A student might spend 45 minutes on the interview, another hour on the write-up and further time spotting issues, and the waitlist grows in the meantime. By structuring the conversation, producing the write-up, spotting issues across practice areas and flagging conflicts, the skill aims to move the student's time from transcription to analysis.

The product of an intake is a formatted case summary. It carries an AI-assisted label, verification prompts and supervision routing. The student analyzes the summary and the professor reviews it.

One decision is deliberately outside the skill's job: whether the clinic takes the case. Acceptance is left to the student's analysis and the professor's judgment. In the skill's words, "Claude accelerates the information-gathering and structuring, not the lawyering."